**Q: I keep hearing "unified Claude" at work. Is that a new model or something?**

The name refers to how people use Claude. Unified Claude brings chat and Cowork together in one experience, so those are the two things being unified.

For an Enterprise organization, the move is treated as a planned change. Claude Academy has a collection called "Move your organization to unified Claude," which takes Enterprise Owners, admins and security teams from a first read to a full rollout in four stages. The first of those stages, "Understand the change," is where you see what changes for your organization's members.